Amara is building an internal dashboard for a logistics firm, with one row for each recurring agent job her team sets up. She needs to know what comes back when a job is created, so she can pick a key and design the columns.

With Claude Managed Agents (beta), a successful `POST /v1/deployments` call returns HTTP 200 and a deployment object. It is marked `"type": "deployment"`, and its ID starts with `depl_`:

```json
"id": "depl_011CZkZcDH3vPqd7xnEfwTai",
"type": "deployment"
```

That `id` suits her as the row key. Anthropic's sample response also contains `agent`, `archived_at`, `async_tools`, `created_at`, `description`, `environment_id`, `initial_events`, `metadata`, `name`, `paused_reason`, `resources`, `schedule`, `status`, `updated_at`, `vault_ids` and `budget`. Her parser should treat `budget` as optional, since it is absent when no budget is set, and should allow `schedule` to be null, which means the deployment is manual-only.